# The policy file in the claude-quickstarts `openshell/` demo

In the `openshell/` demo of anthropics/claude-quickstarts, the worker (`ant beta:worker run`) executes a Managed Agents session's tools inside an NVIDIA OpenShell sandbox confined by `policy.yaml`. Four properties of that file explain several common errors.

The file is a template. Its paths contain the placeholders `SESSION_ID` and `ENVIRONMENT_ID`, and the launcher script `on-work.sh` substitutes the real IDs with `sed` before it calls `sandbox create`. A sandbox built from the file exactly as it sits on disk rejects every call the worker makes, beginning with the heartbeat, with a 403 carrying `"error":"policy_denied"`. Anyone creating a sandbox by hand has to make the same substitution.

Its API allowance is narrow. Only six routes are permitted, the ones used by a session that has no skills and no memory store; the demo covers neither feature. A `failed to download skill` line in the worker log, or `DENIED` on `/v1/skills/...` or `/v1/memory_stores/...` in `openshell logs`, is therefore expected, and the worker continues without the skill. The runbook's advice is to bake skill files into the image and to turn to the `docker-memory/` demo for memory.

The network rule is tied to a binary, `/usr/local/bin/ant`. It applies to `ant` and to whatever `ant` starts, which includes the agent's shell because that shell is a child of the worker. A command launched through `openshell sandbox exec` is outside that family, so `curl` run that way fails with `curl: (7) Failed to connect` even on one of the six routes. Network rules have to be tested through a session.

File rules must include the pseudo-terminal devices. Bash runs on a pseudo-terminal, so `/dev/ptmx` and `/dev/pts` both belong under `read_write`. Without them, read, write and grep keep working while each bash call returns `bash: start bash pty: open /dev/ptmx: permission denied`. File rules cannot change once a sandbox has started, so the correction shows only in a new session.